**Contents of an MCP working group's quarterly update**

A quarterly update from a Model Context Protocol (MCP) working group covers five areas: progress against deliverables, blocked items and escalations, membership changes, upcoming priorities, and resource needs. Working groups are the MCP project's groups that build concrete solutions, and an escalation is a matter passed up to the Core Maintainers. Core Maintainers may take the update up at their meeting, although they are not obliged to.